Most developers who adopt the Model Context Protocol (MCP) in a real-world project write only one side of it. They typically implement either the MCP server or the MCP client. Seeing the two sides exchange messages is useful when learning the protocol, however, and for that reason alone one teaching project covers both. That project is the command-line document chatbot in "Building with the Claude API", a Claude Academy course, which includes a client and a server strictly for educational purposes.